S2S OAuth and Chatbot apps on Zoom get their scopes during app creation, in Zoom Marketplace. The partner-built Zoom plugin's OAuth skill lists the steps:

1. Go to the app at https://marketplace.zoom.us.
2. Click the "Scopes" tab.
3. Select the required scopes, Classic or Granular.
4. Click "Continue".

The token issued to the app then includes all of the configured scopes.